**Listing MCP tools from Rust without an API key**

Someone who wants to confirm that a Model Context Protocol (MCP) server starts and advertises its tools can run the Rust tutorial client before having any Anthropic credentials. Connecting and listing tools both succeed without a key, because the lookup is deferred until a request actually goes to the Messages API. For those requests the client needs `ANTHROPIC_API_KEY`, which can come from a `.env` file (loaded when it exists) or from a shell export, and which must be kept secure.